**`force-for-plugin`**

`force-for-plugin` is a frontmatter field available only to Claude Code output styles shipped in a plugin, which places them in an `output-styles/` directory. Its default is `false`. With the value `true`, Claude Code applies the style automatically whenever that plugin is enabled, overriding the `outputStyle` setting the user chose. When several enabled plugins set the field, the first one loaded is the one Claude Code uses.

```markdown
---
name: Diagrams first
force-for-plugin: true
---
```